An engineering manager at an insurance firm keeps the pricier high-speed option switched off for the whole organization. She then spots two environment variables in a developer's dotfiles that seem to bypass checks, and she wonders whether her setting has been defeated.

It hasn't. In Claude Code, `CLAUDE_CODE_SKIP_FAST_MODE_ORG_CHECK` and `CLAUDE_CODE_SKIP_FAST_MODE_NETWORK_ERRORS` change only the client-side availability check for fast mode, the configuration that makes supported models faster at a higher cost per token. They help on proxy and gateway networks where that check fails, isn't sent or is misread. The API still decides whether a fast mode request is accepted.

When the API rejects a fast mode request because the organization has fast mode disabled, Claude Code retries the request at standard speed and turns fast mode off. From then on, the developer's `/fast` command reports that the organization has disabled fast mode.